**Q: What does the Claude Academy connector learn about me? Does it read my chat or store my searches?**

The connector is anonymous: there's no account, sign-in, or token, it doesn't know who you are, and it doesn't see your conversation. It receives only the search words or page path that Claude sends for a tool call. Server logs record which tool was called, the filter values used, the Academy page read, the number of results or an error code, and the reported name and version of the Model Context Protocol (MCP) client. They never record the search text or your identity. One addition: where search ranks by meaning, one of Anthropic's service providers also processes the search words.